**Someone recommended `maxSurge: 0` for our MCP tunnel Helm install. When is that appropriate, and is it free of downtime?**

Use it if your Claude Enterprise MCP tunnel install must run at the tunnel client limit. The strategy stops an old pod before it starts a new one. Add it under the existing `gateway` key in `values.yaml`, then apply the change:

```yaml
gateway:
  strategy:
    type: RollingUpdate
    rollingUpdate: {maxSurge: 0, maxUnavailable: 1}
```

With a single replica, it does cause downtime. The only pod stops first, so the cluster has no connection during the rollout. If the new pod can't connect, the connection stays down. Check your replica count before you adopt this strategy.